Searching repositories and agent prompts for `ANTHROPIC_API_KEY` and `sk-ant-` covers only some of the places where a `limited` cloud sandbox in Claude Managed Agents (beta) gets Claude keys. Sessions can also use stored credentials, and a key kept that way still has to go when it belongs to the organization running the session or to an organization that it trusts. The store to check is the vault: Claude keys among your vault credentials are removed during the separate cleanup job, with no exception for being vaulted.